Owen suspects that a dropdown in his web app sometimes appears in the wrong spot. Nothing crashes and the list holds the right items, so the problem only shows when someone looks at the page.

Claude's computer use feature can detect this kind of visual layout bug, because Claude takes screenshots of the screen while it clicks and types in the interface. A Claude Academy QA example shows it with a React autocomplete component. Claude ran three tests, and the first two passed. The third, which checked the list's position after pressing backspace, failed: Claude reported that the autocomplete list with "document.pdf" appeared at the top of the page.

Owen can write a similar test case that names the action and the expected position, run it in an isolated environment, and then confirm the reported bug manually.